**Claude sometimes requests several of my tools at once. I tried putting a "no parallel" flag on each tool definition. Where does that setting really go?**

It belongs in the request's `tool_choice` field, not on the individual tools. Requesting several tools at once is called parallel tool use, and the Claude API added a way to turn it off on October 3, 2024. Inside `tool_choice`, set:

```
disable_parallel_tool_use: true
```

With that setting, Claude uses at most one tool. Read "at most" literally: the option caps tool use at one, and by itself it doesn't promise that a tool gets called, so your code should still handle a reply with no tool call.